**Q: First week with the Claude API. After a `web_fetch` call, what does my app receive, and who decides what the website logs?**

Your app receives the fetched web content in the API response. It arrives in a `web_fetch_tool_result` block, which holds a `web_fetch_result` with the URL and the document:

```json
{
  "type": "web_fetch_result",
  "url": "https://example.com/article",
  "content": {
    "type": "document",
    "source": {"type": "text", "media_type": "text/plain", "data": "Article content..."}
  }
}
```

What the website keeps is up to its publisher. Publishers might retain request data, such as fetched URLs and request metadata, and any such retention follows their own policies. That applies even though the web fetch tool is eligible for zero data retention (restrictions apply to Covered Models).